Suppose an application wants Claude to skip its reasoning step entirely on a Messages API request. That is possible on some Claude models and not on others, so the developer first has to confirm that the chosen model permits it. On a model that does, the type `"disabled"` in the `thinking` field switches the reasoning off. With the Python SDK, it is this argument to `client.messages.create`:

```python
thinking={"type": "disabled"}
```